**Plain Go slices for callers and examples**

No SDK wrapper type is involved when a Go developer lists a Claude API tool's permitted callers or its sample inputs. The callers are a slice of strings, and the samples are a slice of `map[string]any`. Both can be prepared as ordinary variables and placed on the same non-beta `anthropic.ToolParam`: the strings in `AllowedCallers` (programmatic tool calling, which also needs `CodeExecutionTool20260120Param` in `Tools`) and the maps in `InputExamples`.

```go
callers := []string{"code_execution_20260120"}             // AllowedCallers
examples := []map[string]any{{"order_id": "A-1001"}}       // InputExamples
```